**Timeline of a Drug Study Under the Clinical Trial Protocol Skill's Guidance**

This sequence arranges the Section 10.4 to 10.6 guidance of Anthropic's clinical-trial-protocol skill (anthropics/life-sciences repository) in the order a drug study under 21 CFR 312 would meet it.

**Before the study.** An Investigational New Drug (IND) submission goes to FDA for a 30-day review, and the study may proceed if no hold is placed. Institutional review board (IRB) approval is also needed, and the Principal Investigator (PI) handles IRB submissions.

**At consent.** The PI is responsible for informed consent, required under 21 CFR 50. Future research use of specimens and data is offered as an optional choice, in a separate section of the consent form or on its own form. Refusing it has no impact on participation.

**During conduct.** The PI runs the study per protocol and in compliance with 21 CFR 50, 56, 312/812 and ICH-GCP. Participant safety, adverse event management, data accuracy, staff supervision and training, supplies accountability and deviation reporting rest with the PI, who remains available for FDA inspections.

**After a serious adverse event (SAE).**
- Within 24 hours: the PI reports to the sponsor, and to the IRB per its timeline.
- 7 days: safety report for fatal or life-threatening events.
- 15 days: safety report for unexpected related SAEs.

**Every year.** Annual reports cover safety, progress, amendments and investigator's brochure updates.

**While specimens are stored.** The protocol names a duration, for example up to 15 years or indefinitely, and a biorepository or sponsor facility. Contact details are kept separately from specimens, and re-contact for additional studies depends on consent.

**At any time.** A participant may withdraw consent for future use and have the specimens destroyed, though data already generated from them may be retained.